# Troubleshooting cma-dispatcher: sandboxes that linger and files that vanish

`cma-dispatcher` provisions one Kubernetes Agent Sandbox pod per CMA session and sweeps its claims at a regular interval. These entries cover common surprises with that cleanup.

**The API returns 404, but the claim is still there.** Read the body of the 404. The sweep deletes only on `not_found_error` with the message `Session not found: <id>`, or on a `terminated` session. A proxy's 404 page, or the 404 sent to an organization without the beta, keeps the claim. A rejected key or an outage keeps it too.

**A running pod disappeared.** When the API reports the session terminated or not found, the sweep deletes the claim together with its running pod.

**An old claim survives `-retention-days`.** Age-based deletion applies to suspended claims whose `anthropic.com/last-active` annotation is older than N days. Check whether the claim is suspended and whether the annotation parses, because a claim without a parsable value never counts as old.

**A session that qualifies for deletion was skipped.** Both sweep rules pass over a session whose handoff (the delivery of a work item to its pod) is in flight. A handoff that resumes a suspended sandbox also refreshes `anthropic.com/last-active` first.

**`/workspace` is empty after a resume on the direct path (`-claim-mode direct`).** See whether the dispatcher runs with `-workspace-claim-size 0`. That setting backs the mount with an explicit emptyDir, which dies with the suspended pod. With a workspace claim instead, the PVC is owned by the Sandbox, outlives a suspend and is rebound on resume. It is still removed when the Sandbox itself is deleted.